**We're reusing one reporting job for a Claude Console organization and a Claude Enterprise one. Will every breakdown in the Usage and Cost Analytics API work for both?**

Not every one. Both organization types share the endpoints, parameters, and response fields of this beta API, but dimensions (the attributes you group or filter by) differ in reach. Dimensions such as `model` and `actor` apply everywhere. `api_key_id` applies only to Claude Console organizations, and `slack_channel_id` only to Claude Enterprise organizations.

An inapplicable dimension generally fails quietly: it is `null` on every row, and filtering on it matches nothing. Grouping your Enterprise data by `api_key_id` therefore yields nulls. Some dimensions return an error instead: `rbac_group_id`, `organization_id`, `claude_project_id`, project tags, and chat and session tags.